A museum's exhibit-guide chatbot on Claude Opus 5.5 re-renders its system prompt as visitors change galleries. Its developer retries any 400 and hopes the next attempt passes. The cause is the preserved-thinking check, which compares each replayed `thinking` block with the `system` prompt, `tools` and messages that originally preceded it.

On Claude Fable 5.1, Claude Opus 5.5, Claude Sonnet 5.5 and Claude Haiku 5.5, a request that fails this check with `prefix_mismatch_behavior` unset might get a 400 or might not, and one outcome promises nothing about later requests. Two routes remove the uncertainty. The developer can make the history append-only, so nothing already sent changes, or can set `prefix_mismatch_behavior`, which opts the request in to enforcement. An app that does neither has to handle both cases: the 400 and the response with no error.